**When a Claude Code session can reach only its own subagents and teammates**

If a Claude Code session's messages go to its own subagents and teammates and nowhere else, check whether it was launched with `--restricted`. Version 2.1.359, dated January 5, 2027, narrowed messaging for such sessions to those recipients, while carving out messaging from cloud sessions. Listing SendMessage among the tools passed to `--tools` is the way to widen what the session may message.